**Bringing a team's existing tools to Claude**

An operations coordinator at a furniture wholesaler begins most mornings by opening the tools her team works in, copying out the figures and notes she needs, and pasting them into a conversation with Claude. By afternoon the pasted material is out of date and she repeats the routine. She wonders whether Claude could be linked to those tools instead.

The Claude feature that fits is called Connectors. Connectors connect Claude to the tools and data sources that a team already uses, which in her case means the places she has been copying from by hand. Her next step is the Connectors collection in the Claude Help Center at support.claude.com, where the articles are grouped under General, Pre-Built Connectors and Custom Connectors.